**A bulk sign-out collides with a directory sync**

During an incident at an airline catering company, a developer signs out a whole department while a member-listing sync runs against the same Claude Enterprise organization. Partway through, the calls return 429, and he goes looking for the sign-out quota.

No such quota exists. The beta endpoint `POST /v1/organizations/users/{user_id}/sign_out` has no separate rate limit. It returns 429 when the organization is over the rate limit that Admin API endpoints share, so other Admin API traffic, such as the sync's calls to `GET /v1/organizations/users`, falls under the same limit.

The `retry-after` header on the 429 response says when to retry. The script should read that header, wait accordingly, and resend the request for the member that failed. Resending is safe, since a request that finds nothing left to end returns 200.